**MCP tunnels in claude.ai: eligibility**

MCP tunnels in claude.ai are open to organizations that meet several conditions. The organization is on the Enterprise plan, has an Owner (an Owner or Primary Owner), and is located in a supported region. It has also obtained access, which is requested from the Anthropic account team. One setting matters as well: API key creation must be on, since the Owner can't create the tunnel's tokens while it is off.